Kwame works in corporate development and needs a valuation of a listed company by Friday. He has his own assumptions ready, and he wants an actual file, not a paragraph of figures in a chat.

The `model-builder` template in Anthropic's anthropics/financial-services repository, in the financial-analysis vertical, builds DCF (discounted cash flow), LBO (leveraged buyout), 3-statement and comps (comparable companies) models as a file. Run as a Claude Managed Agent, it takes this steering event, the instruction sent to its session:

```
Build <dcf|lbo|3-stmt> for <ticker>, assumptions: {...}
```

Kwame picks `dcf`, names the ticker and passes his assumptions in the braces. The template has three leaf workers, or subagents: data-puller, builder and auditor. The middle one, builder, is the only worker with the `Write` tool. The model is a draft, and verifying it is Kwame's responsibility.